**Profile: Niklas Gustavsson of Spotify**

Niklas Gustavsson, Chief Architect and VP of Engineering at Spotify, did not begin as a programmer. "My formal background is actually in biology," he told Boris Cherny, Creator of Claude Code at Anthropic, in an Office Hours interview. He is a molecular biologist by training, and the volume of genome sequencing data during his PhD studies convinced him that he needed to improve his programming. What was meant to be one sabbatical year had become close to 30 years in the industry by the time of the interview. He worked primarily on backend distributed systems for several companies near where he lives, and he has been at Spotify since 2011.

Spotify relies heavily on AI for code. According to the interview's introduction, 73% of the company's pull requests (proposed code changes) were then AI-authored, and a working prototype was within an hour or two's reach for anyone with an idea.

Asked whether a monorepo, one very large shared repository, suits Claude better, Gustavsson singled out a strength that Spotify had noticed. Claude is good, he said, at looking at other code in the repository to get inspiration for the problem being solved. He did not tie this to a particular model version.

Gustavsson and Cherny also compared notes on how their daily work had changed. Cherny said the biggest shift for him was no longer having to edit code. Until then, a model would write perhaps 80% or 70% of it, depending on which model he used, and he always had to go into an IDE (integrated development environment) for the last-mile edits. Gustavsson answered that the change "completely inverted the way I work," adding that it was strange initially and that going back now feels very strange.